Tests for a global flag of the `ant` CLI have to set it in two positions, before the subcommand and after it. When a flag is added or changed and its tests skip either position, the reviewer reports it as Important. The same label applies to code that fills in a constant field like `Type` on a Go SDK param struct even though the SDK's doc comment says the field can be elided. Both checks belong to the repository-specific rules of REVIEW.md in anthropics/anthropic-cli.